# Troubleshooting: `/mcp` lists a managed MCP server as held by a mod

**Symptom.** In one user's Claude Code session, a managed MCP server doesn't connect, and `/mcp` shows it as held by a mod. A mod is a plugin that runs code inside Claude Code.

**Cause.** On Claude Code v2.1.323 or later, a mod the user installed is able to keep a managed MCP server from connecting.

**Why the built-in guard didn't prevent it.** The guard, `sec-default@builtin`, protects the tool list and tool descriptions of a managed MCP server that has already connected. It also stops a user's mod from rewriting the system prompt, the managed `CLAUDE.md` and other managed instructions, and the answer a mod receives when it reads settings. Holding a server back from connecting isn't among the things it blocks by default.

**Is the guard loaded at all?** Either of two conditions is enough:

- The machine has managed settings or a `managed-mcp.json` file.
- The session runs on `/login` credentials for a Team or Enterprise plan.

Users with an API key, or on Amazon Bedrock, Google Cloud's Agent Platform, or Microsoft Foundry, qualify through the first condition only. A session on a long-lived `CLAUDE_CODE_OAUTH_TOKEN` doesn't meet the second, even if a Team or Enterprise login is stored on that machine.

**Fix.** Stop user-installed mods from loading by setting the guard's `allowManagedModsOnly` option to `true` in managed settings.

**Verify.** On the affected machine, launch Claude Code with a directory containing a mod:

```bash
claude --plugin-dir ./first-mod
```

The policy is working when that mod's hooks stay idle and the guard's message, naming the mod and `allowManagedModsOnly`, shows up in the transcript and the debug log.